**We have three teams sharing one Claude API account. Can we split them up without ending up with three separate bills?**

Yes, use workspaces. On Claude Platform, a workspace is a way to organize API usage inside one organization. You can create one for each project, environment, or team, and billing and administration remain centralized for the organization as a whole.

Each workspace you create beyond the default one can be assigned its own members, service accounts, Developer API keys, and resource limits. For your setup, create a workspace per team, add that team's people to it, and give it the keys and limits it needs. The same approach works for separating a staging environment from production.